Output that seems to begin partway through an agent's run usually points to the order of commands. In Anthropic's `ant` CLI, the live event stream of a Claude Managed Agents session (beta) does not deliver events that were emitted before it opened. If the first message is sent and the stream is started afterward, whatever happened in the gap is missed. The fix is to run `ant beta:sessions:events stream` ahead of `ant beta:sessions:events send`, an arrangement known as stream-before-send.